A real estate agent is about to phone a buyer she met weeks ago and cannot remember where that deal stands. Her records are in Follow Up Boss, and she also wants to leave herself a reminder once she has checked.

In the Zapier for Sales plugin on the Claude marketplace, the `lead-lookup` component does both jobs. It finds contacts, leads and deals through Zapier in Follow Up Boss, Salesforce, HubSpot, Pipedrive, Close or LeadConnector. It also adds notes and tasks, and it answers questions about the pipeline, meaning the set of deals in progress. The agent can ask for the buyer's record, have a task added for her reminder, and then ask a wider pipeline question. All three requests fall within what `lead-lookup` covers.